A city bike-tour operator builds itineraries in Azure Kubernetes Service (AKS) pods and is adding a confirmation-email writer on Azure Functions. Both call the Claude API from the same Microsoft Entra tenant, and the developer wants one lifetime limit that works for each.

Set `max_jwt_lifetime_seconds` to `86400` on the tenant's Anthropic federation issuer, the record of the tenant as a token issuer. The Functions app uses a managed identity, whose tokens span up to 24 hours between `iat` and `exp`. The pods use Entra Workload Identity, whose `client_credentials` tokens default to 60 to 90 minutes. `86400` covers both paths, and the wizard's `7500` covers only the default AKS tokens.

The cost is that a leaked Entra token stays exchangeable for longer. Keep each federation rule's `oid` match tight, which limits the identities able to exchange a token, and disable the federation rule if a token leaks.